Productivity, a plugin in the Claude marketplace, has Claude learn three kinds of knowledge about the user's workplace: the people, the projects, and the terminology. The plugin's marketplace listing states the reason for this learning directly, saying that Claude does it "so it acts like a colleague, not a chatbot." That description is the listing's own claim about the plugin.